A developer at a logistics company has written one enormous prompt asking Claude to read a freight contract, pull out the delivery terms, compare them with the carrier's history and draft a negotiation email. The results vary in shape from run to run, and she keeps adding instructions to the same prompt.

The technique on Claude Platform that fits is prompt chaining: breaking a complex task into smaller, consistent subtasks so that each prompt covers a single subtask. It is one of Anthropic's recommended ways to make Claude's output more consistent.

For the freight tool, she could split the job like this:

```text
Prompt 1: Extract the delivery terms from this contract.
Prompt 2: Compare these delivery terms with the carrier's history.
Prompt 3: Draft a negotiation email based on this comparison.
```

The work is the same overall, but every prompt now asks Claude for exactly one thing.